**An encryption key is in place, yet there is nowhere to type**

The developer of a car-wash booking site knows that her organization has its own encryption key for Claude data, so she expects to write an explanation when marking a security control in claude.ai. The page takes her status and never asks for one. She suspects a browser bug.

This is how the Security posture page behaves when an organization cannot save comments. Someone attests, recording how the organization stands on a control, and the page displays no comment box and asks for no answer. Some data-handling settings can cause this, such as those of a HIPAA-ready Enterprise plan. Such a setting applies even if the organization also uses customer-managed encryption keys (CMEK) or zero data retention (ZDR) for Claude Code. She should check the organization's data-handling settings for one with this effect.